Every time the open-source project he maintains cuts a release, Henrik opens his laptop, signs in and updates the public listing for the project's Model Context Protocol (MCP) server by hand. Twice he has forgotten, and a sticky note on his monitor is now the reminder.

His manual routine uses the official `mcp-publisher` CLI against the MCP Registry, which hosts metadata about MCP servers:

```bash
mcp-publisher login github
mcp-publisher publish
```

That login is interactive: it asks him to visit `https://github.com/login/device` and enter a code. Henrik doesn't have to keep publishing by hand, because publishing an MCP server to the MCP Registry can be automated with GitHub Actions. In planning the automation, he should remember that the MCP Registry is currently in preview, and breaking changes or data resets may occur before general availability.